**Green across the board on Test setup. Can I close my ticket and call the S3 bucket for Enterprise Frontier Safeguards done?**

Keep the ticket open until a workspace save succeeds. Enterprise Frontier Safeguards (EFS, in beta) offers customer-owned storage, which keeps a workspace's Sealed Safety Data in a bucket in your own cloud account. **Test setup** checks that bucket when you connect it, but Anthropic repeats the same checks the first time you select the bucket for a workspace and save. A bucket that passed earlier can be refused at that point, for example because a bucket setting or an IAM role has changed in between. When that happens, the Claude Console opens a dialog that lists the failed checks.